A backend engineer is estimating how much plumbing she must build so that an agent can keep working on a long job without losing track. Notion's account of Claude Managed Agents speaks to that estimate. Product manager Eric Liu said that having an infrastructure layer for long-running tasks was really essential. He described the ability to continue running tasks, to manage memory and to have high-quality outputs over time as a critical layer on top of the model itself. Notion got that layer from Managed Agents instead of building it. Liu said, "The best surprise was that we didn't have to set up any of this," and noted that the skills and the different packages Notion needed were very easy to spin up.